The founder of a three-person signage company tracks deals in HubSpot and wants to know what closed this week, what came in, and what has slipped past its expected date.

Anthropic's Small Business plugin answers this in the Pipeline section of its business-pulse skill, which queries HubSpot with `search_crm_objects` and type=deals. It uses the search tool because `get_crm_objects` needs explicit IDs.

For the pipeline by stage, the skill groups deals by deal stage and sums the amount. Deals closed this week are those whose closedate falls in the window and whose stage is closed-won. New leads this week are found by filtering createdate in the window. Stalled or slipped deals are open deals whose closedate is earlier than today, which gives the founder the list of jobs still open after their close date has passed.